"Why can't Claude look through my drafts directory?" a grant writer asks the help desk. She uses Claude Duet for Mac on her nonprofit's Team plan and wants Claude to search last year's proposals. The technician remembers that the organization narrowed which locations Claude Desktop may use, and expects the same short list to work in Claude Duet.

The restriction has a larger effect than that. When an organization limits Claude Desktop's folders in Organization settings, folders aren't available in Claude Duet at all. Folders is the feature that lets Claude search and read files in locations a member adds in Settings > This Mac.

While that limit stays in place, the writer can attach the proposals, drop them into Claude Duet, or open them with the app. Folders also depend on the organization's Computer use setting for Claude Desktop, which is off by default.